**Q: If I give the Claude Code Security Reviewer Action my own list of categories, I lose the built-in checks, right? I'd have to copy them all into my file?**

That isn't how it works. In `anthropics/claude-code-security-review`, the text you supply through `custom-security-scan-instructions` is appended to the security audit prompt after the default "Data Exposure" category. All of the default categories are therefore still checked, and your custom categories extend the default scan without replacing it. Copying the defaults into your file is unnecessary, and the action's documentation advises checking the default categories so that you avoid duplicating them.